**Working on an urgent bug and a feature at once**

Pedro has Claude halfway through building a search feature when a customer reports a broken checkout. His usual move is to abandon the feature, fix the bug, and later try to remember where he left off.

Parallel sessions in Claude Code Desktop, the Code tab of the Claude desktop app, let him keep both going. A session is a conversation with Claude about his code, and he can open additional sessions from the sidebar to work on multiple tasks at once. He leaves the search session running and opens another for the checkout bug. Optionally, each session can work in its own Git worktree, a separate working directory for the same repository; using worktrees is his choice and not a requirement. The Code tab needs a Pro, Max, Ultra, Team, or Enterprise subscription.